AI Fluency for Scientists (beta), a Claude Academy course, advises reading the privacy policy of any AI tool that a person plans to share data with. The advice covers every such tool, Claude included, and the reading comes before the sharing. The course adds that policies change, so the policy should be read again from time to time.